`max_tokens` on Claude Sonnet 5.6 includes the model's thinking, so it needs room for both thinking and the answer. The field is spelled `maxTokens` in the Java and PHP SDKs and `MaxTokens` in C# and Go. Claude Sonnet 5.6 can hit the limit before producing an answer, particularly when the effort parameter is at `max`. In that case, lower the effort level or raise the limit, which goes up to 128,000 tokens. Stream the response when the limit is large.